**Is `granted_at` on a plugin share always the date it was first shared? I want to use it as a "shared since" column.**

Only until the owner edits the share. In the Claude Enterprise Plugins API, `granted_at` is when the share was given, but if the owner later changes the share in claude.ai, it becomes the time of that change. A "shared since" label could therefore show a later date than the original grant.

A share, listed by `GET /v1/organizations/plugins/{plugin_id}/shares` for a member-owned plugin, has four fields: `type`, `plugin_id`, `target` and `granted_at`.

```json
{
  "type": "plugin_share",
  "plugin_id": "plugin_01Mr2wP7sU3aJ8vX5cY6nS9t",
  "target": { "type": "organization_member", "user_id": "user_01WCz9BvGLdMYRUMmcAxMWvW" },
  "granted_at": "2026-08-20T15:12:00Z"
}
```